A finished run leaves the browser toolset open, which is what lets one driver instance handle several runs in a row. The tool runner in Anthropic's Python and TypeScript SDKs never closes this beta toolset, so the developer must close it when all runs are done. In Python, a `with` block does that:

```python
with ExampleBrowser() as browser:  # made-up provider's driver
    ...  # create one or more runners with tools=[browser]
```

The TypeScript counterpart is `await browser.close()` inside a `finally` block.